**Prerequisites for Workload Identity Federation on the Claude API? One of our clusters is air-gapped.**

There are three. First, you must hold the admin role in your Anthropic organization. Second, you need an identity provider that supports OpenID Connect (OIDC) and exposes a JWKS endpoint Anthropic can reach; the JWKS is the set of public keys used to check the signatures on your provider's JWTs. Third, the workload itself has to be able to get an identity token from that provider.

The air-gapped cluster is covered by an alternative to the second item. In place of a reachable endpoint, you can supply a JWKS document that you paste in. On the federation issuer, the resource that registers your provider, this corresponds to the `inline` JWKS source.